Clinical Trial Forecast, a five-phase skill in Anthropic's `anthropics/life-sciences` repository, finishes with modeling and writing. Phase 4 is named Model: it builds a Monte Carlo simulation of the trial, and a critic reviews that simulation. Phase 5 is named Report: it writes the report, and afterwards each headline claim in the report is checked and corrected. The skill runs in Claude Science and estimates the probability that a registered trial meets its goal.